# How to prepare MCP tool definitions before creating an agent

These steps apply to Claude Managed Agents (beta on the Claude API and Claude Platform on AWS, header `managed-agents-2026-04-01`) when a self-hosted sandbox worker serves tools from Model Context Protocol (MCP) servers. Each MCP tool is declared as a `custom` tool, one that your own code runs, and its `name`, `description`, and `inputSchema` map onto the custom tool's fields.

1. **List the tools of every server.** Include all pages if a server paginates its list.
2. **Compare names across servers.** An agent cannot hold two tools with one name. Where two servers both expose `get_status`, for example, write the wrapper yourself as `orders_get_status` and make it invoke the original `get_status` on that server.
3. **Fill in descriptions.** The field is mandatory and an empty string does not satisfy it.
4. **Search each schema for references.** Keywords such as `$ref` are refused at any depth. If Pydantic or a similar generator moved schemas into `$defs`, inline them ahead of the declaration.
5. **Inspect the top level.** `oneOf`, `anyOf`, and `allOf` are refused there.
6. **Leave common keywords alone.** `title` and `additionalProperties` are among those accepted.

A declaration that passes all six steps:

```json
{
  "type": "custom",
  "name": "orders_get_status",
  "description": "Look up an order in the internal fulfillment system by order ID.",
  "input_schema": {
    "type": "object",
    "title": "OrderStatusInput",
    "properties": {
      "order_id": { "type": "string", "description": "The order ID" }
    },
    "required": ["order_id"],
    "additionalProperties": false
  }
}
```

The worker must register its implementation under the same `orders_get_status` name. That takes the SDK's `EnvironmentWorker` (Python, TypeScript, or Go), since the `ant` CLI worker cannot register custom tool implementations.